**"Claude couldn't sign you in to `<server-name>` through this plugin."**

This Claude Desktop on 3P (third-party) message, about a plugin's remote MCP server, directs attention to the server's authorization server. Check two things there. First, it needs a registration endpoint. Second, it must accept this redirect URI:

```
claude://claude.ai/mcp-auth-callback/sdk
```

A different message that says "can't" rather than "couldn't" has its own checks, which involve the device and the server's entry.